**Claude is partway through a session in a channel I'm about to remove from Claude Tag. Are running sessions spared? I'd also like to hang on to a few transcripts.**

Running sessions aren't spared. Removing a Slack channel deletes its Claude Tag sessions and their transcripts, including sessions still in progress. Some sessions that were restarted or expired can remain, along with their transcripts, so removal doesn't guarantee that every one is gone.

Because you can't undo a removal, export the transcripts you must keep before sending the delete request. The transcripts name the channel by its agent ID. Note also that the Claude Tag API (beta, Claude Enterprise organizations only) usually refuses a removal while Claude is on in the channel.